Version-controlled files plus `ant apply` form the recommended way to define agents and environments for Claude Managed Agents. The definitions are written as files and kept under version control, and `ant apply`, a command of the Anthropic CLI, syncs them to the platform. The recommendation covers both resource types. For a PHP project, it takes the place of calling `$client->beta->agents->create` and `$client->beta->environments->create` from code, which remain available when provisioning has to be programmatic.

```bash
ant apply
```